**One tool call or many: gathering them from a Claude response**

A single Claude turn can hold one tool request or several, because parallel tool use is on in the Messages API unless `disable_parallel_tool_use` is set. Client code therefore has to look through all of `response.content` and not only at one block. In Python, filtering on the block type does this:

```python
tool_calls = [block for block in response.content if block.type == "tool_use"]
```

Each `tool_use` block is one tool call, with an `id`, a `name` and an `input`. This comprehension appears in Anthropic's Claude Cookbook notebook "Encouraging parallel tool calls with a batch tool", dated March 5, 2025, which runs on `claude-sonnet-5-5`.